**My check-by-resend returned a 429, which answers nothing**

*To learn whether a failed create was stored, I sent Create a plugin again, expecting success or a name conflict. I got neither. Is there special handling?*

There is none. In the Plugins API on Claude Platform, any response to a resent create other than success or `409 plugin_name_taken` is handled by its status, like any failed upload:

* `429`: wait for the time in `retry-after`, then send again.
* `400`, `401`, `403`, or `413`: fix the cause.
* `404`: check the IDs you sent and the other causes of a `404`. If none fits, treat it as a `5xx`.
* `503` with `registration_pending`: run the registration again.
* Another `5xx` or no response: check again whether the upload was stored.